A commercial planner's product is years from launch, and today's list of rivals may not match the market it eventually enters. She needs a view of how things could shift. The competitive map written by the asset-comps skill, in Anthropic's anthropics/life-sciences repository on GitHub, addresses this under Competitive Dynamics, with a short paragraph on each of three topics:

```markdown
**Temporal projection**: What will the landscape look like at subject asset's likely launch?

**Combination threats**: Multi-target approaches that could change competitive calculus

**Emerging threats**: Novel modalities or approaches
```

The subject asset is the drug being assessed. Temporal projection speaks most directly to her question, since it looks at the likely launch rather than the present. The other two paragraphs cover multi-target approaches and new modalities. All three are written as prose, without lists.